Project scope enables a Claude Code plugin for everyone who works in a repository. Claude Code writes the entry to `.claude/settings.json`, a file you commit. The commit switches the plugin on for collaborators, but it doesn't download anything to their machines. Each collaborator therefore runs the install once per clone, substituting the plugin's name and the name of its marketplace (the catalog it comes from):

```bash
claude plugin install <name>@<marketplace> --scope project
```